**Two Ambassadors' Accounts of Anthropic's Claude Campus Program**

Anthropic says that joining a Claude campus program brings access to AI workshops led by its team, connections with students around the world, and the chance to engage Anthropic teams on Claude features or product ideas, with input that can influence Claude's development. Two ambassadors have described the role in their own words.

Zain Mirza of LSE touched on both feedback and community: "Being a Claude Ambassador has been one of the most rewarding parts of my university experience—from planning packed-out AI events to giving direct feedback to the team to shape the future of education." Mirza also reported building friendships and growing their network threefold.

Charles Zuo of NYU focused on how far the role reached: "Being a Claude Campus Ambassador gave me the opportunity to spark meaningful conversations about AI, not just with students, but also with researchers, professors, and staff across campus." Zuo found it exciting to help more people explore how Claude can support their work while advancing awareness around safe, responsible AI.

The undergraduate track shows what an ambassador's event work can consist of. An undergraduate in the program collaborates with Anthropic to set up and lead a Claude Builder Club, a campus club for AI builders. The job includes running hackathons and demo nights and organizing workshops, both technical and non-technical, that feature Anthropic guest speakers. Club leaders also pass regular updates, tips and resources such as API credits on to members.